Zoho Books `get_organization` returns three values that the `smb-onboard` skill in Anthropic's Small Business plugin uses for a business's locale: `country_code`, `currency_code` and `fiscal_year_start_month`. According to the skill, `fiscal_year_start_month` is a zero-based month index, so January is 0. It marks the month in which the financial year starts, and the year end is the last day of the month before it.